**SEP-1686 has no handshake for tasks. How does a client find out whether a server supports them?**

By trying. In the Model Context Protocol (MCP) tasks proposal SEP-1686, created 2025-10-20, support is discovered implicitly through use. The client optimistically adds task metadata to its request. To learn that support is missing, it can call `tasks/get`, the method for checking a task's status, and handle whatever errors come back. It then falls back to handling the direct response to its original request.

The authors chose this so that no complex handshake or feature-detection protocol was needed, and they considered the result more resilient and easier to implement. The proposal is preserved as a historical design, so the current MCP specification decides what clients must do today.